**`thinking` blocks at the start of Claude Opus 5.6 responses**

A `thinking` block is a content block type in Messages API responses, distinct from a `text` block. Claude Opus 5.6 has thinking on for every request, so any of its responses may open with one or more of these blocks. Claude Opus 4.8, 4.7, 4.6, 4.5 and 4.1 work differently: on those models, thinking stays off unless the request asks for it.